**Q: The context indicator in my Claude Code VS Code chat panel doesn't show at the start of a conversation. Can I get it to appear earlier?**

Yes, by lowering `claudeCode.contextUsageThreshold`. The Claude Code VS Code extension shows the context indicator when context usage exceeds the percentage in this setting. The default is `50`, so the indicator appears once usage passes 50 percent.

A value of `25`, for example, brings it up after usage goes above 25 percent, while a higher number such as `80` delays it. The setting requires extension v2.1.330 or later, and you change it by searching VS Code's settings for its full name.